For working with design reviews from Claude, the Pi Security plugin, an agentic product security platform in the Claude marketplace, supplies a get tool, a list tool and two create tools. The get tool is `pi_design_review_get` and the list tool is `pi_design_reviews_list`. Creation is split between a Markdown variant, `pi_design_review_markdown_create`, and a URL variant, `pi_design_review_url_create`. Together these four form the plugin's design review group.